**How Anthropic knows a key belongs to your organization**

An agency builds travel-itinerary assistants for several clients and keeps a template for creating encryption keys in whichever cloud a client uses. The template names each key after the client, on the assumption that a clear name shows who owns it.

For customer-managed encryption keys (CMEK), where the client's key wraps the data keys that encrypt stored data at Anthropic, the link is an identifier. The key carries the Anthropic organization ID, which ties it to that organization. Depending on the key management service (KMS), the ID goes in a key policy condition, a label, or a tag, and the CMEK setup page for that KMS shows where.

The template needs one special case. On Claude Platform on AWS, the key policy names the AWS account instead of the organization ID.